# Sharing Claude Code Configuration Across a Team

Claude Code is designed to work well with no customization. Once a team does start changing its behavior, two questions follow: where a setting should apply, and how colleagues receive it.

**Scope.** Configuration can be applied at four levels: to a codebase, to a subfolder, to an individual user, or to a whole organization through enterprise-wide policies. A preference that only one developer cares about suits the per-user level, while a convention that holds for one part of a large repository suits the subfolder level.

**Distribution.** Settings are written in a file named `settings.json`. The Claude Code team's advice is to commit that file to git, so that a customization made by one person benefits everyone who works in the repository.

**Environment variables.** Claude Code has dozens of settings and environment variables. A team could write a wrapper script, meaning a small shell script that exports variables and then launches `claude`. The `"env"` field in `settings.json` removes that need, because the variables are declared in the settings file itself.

**Extra folders.** Work that spans repositories requires Claude to reach folders beyond the one it was started in. Listing those folders under `"additionalDirectories"` in the team's `settings.json` includes them every time, so nobody has to remember the `--add-dir` flag at launch.

Consider a team whose web app depends on a shared component library kept in a second repository. One committed `settings.json` can hold the environment variables the team uses in `"env"` and the library folder in `"additionalDirectories"`, and each developer gets both by pulling the repository.